Teams that call Claude through Microsoft Foundry, Amazon Bedrock (bedrock-runtime included), Claude Platform on AWS, Claude Models on Google Cloud (Anthropic managed or Google managed) or the Claude API itself can have a refusal retried automatically on other models they choose. They supply a list of models, and a middleware in the SDK works from that list when a request is refused. This feature is called client-side fallback, and each of these platforms offers it in beta.